Letting Claude work with a running web app, taking screenshots, filling forms and checking that the UI behaves correctly, is useful in several frontend tasks. A React, Vue or Angular project may need component tests, end-to-end validation of user flows, screenshot-based visual regression checks, help debugging a UI problem, or testing of multi-step forms. In those cases the Claude Code Setup plugin's claude-automation-recommender skill points to Playwright MCP, a Model Context Protocol (MCP) server it describes as best for frontend browser automation, testing or screenshots.